**Q: A session overwrote a good memory with junk, and a second memory got deleted outright. Can I get both back?**

Yes, by writing old content back yourself, since Claude Managed Agents memory stores (beta) have no dedicated restore endpoint. For the overwritten memory, retrieve the memory version (the immutable snapshot) you want and send its `content` through update, `POST /v1/memory_stores/{memory_store_id}/memories/{memory_id}`. In Python, with `version_id` as the good version, `mem` as the memory and `store` as its store:

```python
version = client.beta.memory_stores.memory_versions.retrieve(
    version_id,
    memory_store_id=store.id,
)
client.beta.memory_stores.memories.update(
    mem.id,
    memory_store_id=store.id,
    content=version.content,
)
```

For the deleted memory, retrieve its version the same way and pass the content to create, `POST /v1/memory_stores/{memory_store_id}/memories`. This works only if that version is still retained, and past versions might be deleted after 30 days.